Lena customized how the rows for Claude Code's helper agents looked in her terminal, and she was fond of the result. After updating, the rows are back to their plain appearance. The entry is still in her settings file, and she worries that it will now break loading.

The entry is `subagentStatusLine`, and the helpers are subagents, the agents to which Claude hands parts of a task. Claude Code 2.1.323 (November 12, 2026) removed the `subagentStatusLine` setting. Subagent rows always use the default look from that version on.

Her worry about loading is unfounded: settings files that still hold the key load as before. Lena can delete the line to keep her file tidy or leave it where it is. Editing its value won't bring the custom appearance back, because the setting no longer exists.